**Q: If I type the Engineering plugin's code review command with nothing after it, it just errors out, right?**

No. The code-review skill in the Engineering plugin of Anthropic's anthropics/knowledge-work-plugins repository tells Claude to ask what to review when no specific file or URL is provided. The normal way to invoke it is with a target after the slash command:

```
/code-review <PR URL or file path>
```

Here PR means pull request. The skill's argument hint is slightly broader than that usage line and reads "<PR URL, diff, or file path>", so a diff is also a listed input. Leaving the argument off leads to a question from Claude about which changes you want reviewed.